**`paths: ["**"]` with `seats: 2` in Claude Approvals**

`paths` and `verdict` are keys of a rule in the Claude Approvals policy file, `.claude/approvals.yml`. The first names the changed files that the rule matches, and the second says what Claude does and who has to approve.

```yaml
paths: ["**"]
verdict: { claude: comments, seats: 2 }
```

Here the pattern `**` matches every file. The verdict requires two people to approve, and the pull request's author can count as one of them. Claude's part is to comment.